The `relay authenticated` log message comes from the tunnel client of a Claude Enterprise MCP tunnel and means that Anthropic accepted the connect token. In a healthy check, these lines list your route names and the log has no `at capacity` line. They are not proof that a connection is open now, or that the domain and certificate are correct. When a server has a connector, add a tool call test. Research preview tunnels need release 3.0.0 or later for this check.